Three colleagues at a hotel group have all edited the concierge agent, and the hand-kept changelog stopped matching reality weeks ago. The Ruby developer wants to know how many revisions exist and when each was made, without asking around.

Claude Managed Agents already tracks this, because each update that changes an agent creates a new, immutable version. The Ruby SDK reads that history with `client.beta.agents.versions.list`, which takes the agent ID. The list is paged, and `auto_paging_each` walks across all the pages:

```ruby
client.beta.agents.versions.list(agent.id).auto_paging_each do |version|
  puts "Version #{version.version}: #{version.updated_at.iso8601}"
end
```

Each item exposes its number as `version.version` and its update time as `updated_at`, which `iso8601` formats as a timestamp string. One line is printed per version, giving the hotel team a dated list to compare with its own notes.